Should an Ether holding rule mention which wallet the coins sit in? A junior accountant at a staking company asks this while reviewing draft mappings. In the TRES Finance plugin's tres-erp-rule-suggestions skill, the answer depends on the organization's cost basis mode. In `by_wallet` mode, also indicated by `cost_basis_by_internal_account: True`, inventory is tracked per wallet, so the wallet is the primary condition for inventory rules. In `by_asset` mode, inventory is tracked per asset across the entire organization, so the primary condition is asset_class, and the skill states in bold: "No wallet conditions on inventory rules." If her company runs `by_asset`, the Ether inventory rule is conditioned on the asset class and names no wallet. If it runs `by_wallet`, the rule is built around the wallet instead.